**Q: I sent Claude a sharp, well-lit photo, asked how many items were in it, and the count was off by one. I thought a clear image was all it needed. Is my photo the problem?**

The prompt is worth checking first. With Claude's vision capabilities, simple prompts often produce poor results even when the image is clear. The Claude Academy course on Claude with Google Cloud's Vertex AI gives a matching example: asking "How many marbles are in this image?" about a photo of 12 marbles might return an incorrect count of 13. In that course, Claude reached the correct count of 12 when the prompt supplied a step-by-step counting method with a verification pass, and also when it included an example image labeled with its count.